**Role values that an invite response defines but a request cannot use**

Four role names, `admin`, `membership_admin`, `owner` and `primary_owner`, are not options when creating an invite with `POST /v1/organizations/invites` in the Claude API, yet they are valid values on the returned invite object. The response type covers those four plus the five requestable roles: `user`, `managed`, `developer`, `claude_code_user` and `billing`. Code that parses the response therefore has nine possible strings. They make up `OrganizationRole`, the type of the `role` field on `OrganizationInvite`.